When one transaction has just been created in TRES Finance and its row is pending or backdated, a link can pin it so that the row appears right away in the ledger. The link identifies the transaction by its hash and sets the date mode to all time. In the tres-ledger-link skill of the TRES Finance plugin for Claude Code, that means setting the `transactionHash` parameter together with `dateType=All%20time`.